The output contract of the clinical-note-extract skill, in Anthropic's anthropics/healthcare repository, splits each field's data between two stages. The extraction worker emits only what it read:

```
{value, span, location, presence?, temporality?, experiencer?, null_reason?, unit?}
```

Validation then attaches `span_verified` along with whatever the field's `check` produced, such as `code`/`code_status`/`display` for a terminology check or `range_flag` for a range check.